The general manager of a family-run dealership wants fresh articles on his website that search engines will find, yet he does not want them to sound like every other dealer's. Cox Automotive's Dealer.com managed services uses Claude in Amazon Bedrock for this work. According to Anthropic's case study, it creates blog posts and landing pages for dealer websites that are optimized for SEO (search engine optimization) and that previously took multiple days to produce manually. The content keeps each dealership's unique voice and can be tailored for specific audiences, and it draws on Cox Automotive's deep vehicle knowledge for technical accuracy. As a result, the case study says, clients are getting high-quality marketing content online faster than before.